The phone verification code for a Claude account is six digits long and is delivered by text message to the number the person entered while creating the account. Its function is to confirm access: when the person types the code on the verification screen, that shows they have access to the phone number they provided.